**Q: I've been chatting with the claude-cookbooks research agent on Modal for a while, and I'd hate to lose it all. My understanding is that conversations outlive a sandbox restart. Is that so?**

Yes, with the default configuration. The deploy script `modal_app.py` in Anthropic's claude-cookbooks repository mounts a `modal.Volume` at `/data`. That path is the default for the agent image's `CLAUDE_CONFIG_DIR` environment variable, the directory to mount for persistence. It is the same `CLAUDE_CONFIG_DIR` approach that the Tier 1 local Docker deployment uses. With the volume mounted there, session transcripts survive sandbox restarts. The cookbook adds one caution: `modal.Volume` has explicit commit semantics, which matters when many sandboxes write many sessions concurrently.